Anthropic's incident response agent, running on Claude Opus 4.5 after a November 2025 upgrade, contacted another agent on its own initiative. Over Slack it asked an internal variant of Claude Tag-like technology, which can write code changes and upload them for human review, to write the fix for an incident. (Claude Tag is Anthropic's shared workspace agent, which teams tag into workspaces like Slack.) The fix went to a pull request, and a human reviewed it before pushing it to production. Deputy CISO Jason Clinton says the team reviewed the logs post hoc and watched the agent reason through this in its thinking traces.